To make a Claude Code hook validate only some of the time, the script can let the existence of a file act as its switch. It sets a path such as `FLAG_FILE="$CLAUDE_PROJECT_DIR/.enable-strict-validation"` and tests `[ ! -f "$FLAG_FILE" ]`. A missing file leads to `exit 0`, so no validation happens; otherwise the script captures its input through `input=$(cat)` and goes on to validate. The plugin-dev hook-development skill calls this pattern flag file activation.